`Benchmarker`, imported from `scib_metrics.benchmark`, is the scib-metrics class that the scvi-tools skill's sysVI reference (bio-research plugin, `anthropics/knowledge-work-plugins`) uses to score cross-system integration quantitatively. It receives the AnnData object, `"system"` as the batch key, `"cell_type"` as the label key, and a list holding the embedding name `"X_integrated"`. Calling `bm.benchmark()` then runs the evaluation.

```python
from scib_metrics.benchmark import Benchmarker

bm = Benchmarker(
    adata,
    batch_key="system",
    label_key="cell_type",
    embedding_obsm_keys=["X_integrated"]
)

bm.benchmark()
```